Last month, a catering company's script could update Claude's menu-planning instructions for Slack. Now it gets `400` with `bundle_attachment_not_supported`, and the list of places where the configuration is attached shows only ordinary channels.

A likely cause is that someone also attached this Claude Tag Bundle to a project or to an Enterprise Grid as a whole. The Claude Tag API (beta, Claude Enterprise only) doesn't support those attachments, and one of them blocks changes to the Bundle's instructions, repositories, plugins, credentials, and domain entries. Deleting credentials is the single exception.

The list looks clean because of what it contains. A Bundle target records one Bundle attached to one Slack channel or workspace, and most unsupported attachments have no Bundle target, so they might not appear. The developer should trust the error code over the list and ask an organization owner or Claude Tag admin to make the change in claude.ai.